**Can I reuse the Developer API key from our app to read Claude Academy enrollments, or must I bother our admin?**

You need a different key. `GET /v1/organizations/academy/enrollments` in the Admin API accepts only an active Enterprise Admin API key, sent in full. Each of these gets a 401:

- a Developer API key
- a Console Admin API key
- a key that was disabled or deleted
- a key that was only partly sent

When you ask for the key, also ask for the `read:academy` scope. An Enterprise Admin API key without it gets a 403 with the message `Missing required scopes. Got: {scopes} Needed: {scopes}`. The fix for that 403 is to create a key that has the scope.